`'id' in event` is the TypeScript check that separates identifiable events from live previews on a Claude Managed Agents stream. Live previews have no `id`, so a loop that deduplicates by event ID drops them before it consults its set of seen IDs. Here `stream` is the open session stream, `seenEventIds` is a `Set<string>`, and `handle()` is your handler:

```ts
for await (const event of stream) {
  if (!('id' in event)) continue // live previews have no id
  if (!seenEventIds.has(event.id)) {
    seenEventIds.add(event.id)
    handle(event)
  }
  // terminal checks follow here
}
```